**Where are the Claude Tag Slack methods in the Python SDK?**

*Q: Can't find them. What's the path?*

Look under `client.beta.organization.claude_tag`. The Claude Tag API, which manages Claude's settings in Slack, is in beta and limited to Claude Enterprise organizations. Use `slack_channels.list` to find channels, `slack_channels.update` to change one, and `slack_workspaces.update` to change a workspace. Each update method takes the object's ID first, then a `settings` dictionary with keys such as `enabled`, `instructions` or `guest_policy`.

```python
client = anthropic.Anthropic()

channel = client.beta.organization.claude_tag.slack_channels.update(
    "slch_011CZkZmRt4vNq8sHbYw2KdX",
    settings={"enabled": False},
)

workspace = client.beta.organization.claude_tag.slack_workspaces.update(
    "slws_011CZkZnWa7xPc3uJfZe5LgT",
    settings={"guest_policy": {"type": "restrict"}},
)
```

Channel IDs begin with `slch_` and workspace IDs with `slws_`. Note that the guest policy change shown here can end Claude's running sessions in channels that inherit it.